`skipApprovalsEnabled` set to `true` offers users of Claude Desktop on 3P the **Skip all approvals** mode, in which Claude runs tasks without asking, but three conditions override the key. Any one of them turns the mode off:

* The key `disableBypassPermissionsMode` is `true`.
* Claude Code managed settings on the device set `permissions.disableBypassPermissionsMode` to `"disable"`.
* The organization is HIPAA-ready and uses the Enterprise Admin Console.